**Collecting ratings of Claude's replies in Claude Desktop**

Henrik leads the Claude Desktop rollout at a furniture manufacturer and had been gathering opinions about Claude's answers in a shared spreadsheet that few people filled in. The company already runs a collector that receives the app's telemetry.

The managed configuration key `otlpDesktopLogLevel` covers this. In Claude Desktop v20.3155.1, released 2026-12-24, every level except `off` began to also let people rate Claude's replies in the Claude tab. Each rating goes to the organization's collector, so Henrik needs the key at any level other than `off` and reads the ratings there.

He should know what arrives with them: each rating is sent together with what the person typed, whatever `otlpContentCapture` says. A later release, v20.10192.0 (2026-12-29), added a boolean key named `rateChatsEnabled` (Rate chats).